Claude Meetings, Anthropic's product for adding Claude to video calls, isn't available to some organizations while it is in beta. The announcement of November 12, 2026 says these include organizations with zero data retention (ZDR), HIPAA-ready configuration, or customer-managed encryption keys (CMEK). Anthropic gives the three as examples included among the excluded organizations.